Exactly one thousand rows: that is what a genealogy hobby site gets whenever it exports the history of a long agent run that cross-references old ship passenger lists. The round number made the developer wonder whether the rest had been discarded.

It matches the default page size. In Claude Managed Agents, polling for session events uses a paginated list endpoint:

```
GET /v1/sessions/{id}/events
```

Two query parameters control it. `limit` defaults to 1000, which is the size the export has been getting because it never set one. `page` selects the page of the list. An export of a longer run has to go on to the following pages through `page` instead of stopping after the first response.

The call returns immediately and is not a long-poll. The Python SDK call for the same list is `client.beta.sessions.events.list()`.